**Admin API key works, but no Enterprise seat activity comes back**

*Our company has Claude Enterprise. I call `/v1/organizations/usage_report/claude_code` successfully, yet the people who log in through claude.ai are absent. Do I need a different parameter?*

No parameter will add them; you need a different API. That endpoint belongs to the Claude Code Analytics API, which does not return usage from subscription sign-ins. For a Claude Enterprise organization, Claude Code activity by claude.ai users is reported by the Claude Enterprise Analytics API. The credential differs too: the Claude Enterprise Analytics API uses an Analytics API key instead of an Admin API key. It is limited to Claude Enterprise organizations and is not offered on other plans, so Pro, Max, and Team subscribers cannot use it.